**Why `initialize` can wait up to 250 ms**

A wait of as much as 250 ms during `initialize` became possible in release 0.3.281 of the Claude Agent SDK for TypeScript. It accompanied a speedup: the handshake with in-process MCP servers moved inside the SDK, which shortened startup for the affected `query()` sessions. The sessions concerned are those whose servers are built with `createSdkMcpServer`.